`client.beta.messages` is the beta counterpart of `client.messages` in the Anthropic Python SDK. `client.beta.messages.create(**params)` sends POST /v1/messages and returns a `BetaMessage`. `client.beta.messages.count_tokens(**params)` sends POST /v1/messages/count_tokens and returns `BetaMessageTokensCount`. The non-beta `client.messages.create` and `client.messages.count_tokens` call those same two paths, but they return `Message` and `MessageTokensCount`.

```python
message = client.beta.messages.create(**params)      # BetaMessage
count = client.beta.messages.count_tokens(**params)  # BetaMessageTokensCount
```